**Q: Ten at once: does that mean the Claude orchestration mode example can only handle ten subtasks per workflow?**

Those are separate limits. In the Python example for the Claude API, `MAX_CONCURRENT = 10` caps how many subagents are in flight at the same moment. `MAX_TOTAL_SUBTASKS` caps how many prompts the fan-out step accepts from one call to the `Workflow` tool, which lets the model queue a large backlog without launching all of it together. The PHP port ignores `MAX_CONCURRENT` and runs subagents sequentially.

Each accepted prompt goes through the journal, a local JSON file of earlier results, so work that is already recorded isn't repeated. Failures are isolated per subagent: a broken one is reduced to an error string, and the run continues. Fan-out multiplies token usage, so reserve the mode for work that justifies the cost.